**Moving Claude renewals to a different card**

A subscriber who wants upcoming Claude charges to land on another card can make the switch without help, as long as the Pro, Max, or Ultra plan was bought on the web. In Settings > Billing, the subscriber clicks "Update" beside the payment method, types in the new card's details, and clicks "Update" to save the change. Billing on the old card stops. Every later renewal goes to the card just entered, which is now the subscription's default payment method.